**The per-turn expiry check in Claude Desktop on 3P**

The per-turn expiry check is the step in which Claude Desktop on 3P looks at the expiry of its cached credential before each turn. The credential comes from the credential helper, the executable set in `inferenceCredentialHelper` that prints an inference token. If the credential has expired or is about to expire, the app re-runs the helper first and then sends the turn. The user sees no sign-in prompt and does not relaunch the app. The check does not happen when `inferenceCredentialHelperTtlSec`, the cache time, is 120 seconds or less.